**The transcript-share follow-up in Claude Code**

The transcript-share follow-up is an optional second step that may appear after Claude Code's session rating prompt, separate from the rating. It asks, "Can Anthropic look at your session transcript to help us improve Claude Code?" and offers three answers. **Yes** agrees to share the transcript. **No** declines and sends nothing. **Don't ask again** declines and also keeps the question from appearing in future sessions. An upload happens only when the user explicitly picks **Yes**.